**Every turn of my long-running session now opens with `mcp_connection_failed_error`, once per MCP server, yet the servers themselves are healthy. What's going on?**

That pattern is what Claude Managed Agents (beta) produces after an organization admin turns off the MCP connector in the Claude Console. Sessions that already exist keep running, but they lose their Model Context Protocol (MCP) tools. At the start of each turn, the session emits one `mcp_connection_failed_error` for each MCP server, so an agent with three servers gets three errors per turn. The same error type also covers unreachable servers, but when all of them fail on every turn while staying healthy, check the Console setting with your admin. The setting isn't available on Amazon Bedrock.